# Design note: keeping Claude Code subagents from waiting too long

Our unattended Claude Code sessions delegate work to subagents and run with `CLAUDE_CODE_RETRY_WATCHDOG` set. Every wait setting below depends on that variable.

**General cap.** `CLAUDE_CODE_RETRY_WATCHDOG_MAX_USAGE_LIMIT_WAIT_MS` sets how many milliseconds one request will wait for a plan usage limit, such as the session or weekly limit, to reset. It requires v2.1.301 or later and is uncapped by default. We chose two hours. If the reset lies beyond the cap, the request fails right away. The exceptions are when usage credits have room or the API couldn't check them, and then the request is retried until it succeeds or the cap passes.

**Subagent cap.** `CLAUDE_CODE_RETRY_WATCHDOG_MAX_SUBAGENT_MODEL_LIMIT_WAIT_MS`, from v2.1.336, applies those same fail-or-retry rules to a subagent waiting on a per-model weekly limit like the Opus limit. For a Fable model it extends to the session and weekly limits. It is also uncapped by default. With both variables present the lower cap applies, so our ten minutes governs these subagent waits.

**Rechecks.** While a request waits, `CLAUDE_CODE_RETRY_WATCHDOG_USAGE_LIMIT_RECHECK_MS` (v2.1.305 or later) lets Claude Code test whether the limit was lifted early and send the request immediately if so. The value is the minimum interval between checks. Only plain digits between `60000` and `10800000` work, and an unset or out-of-range value produces no checks.

```bash
export CLAUDE_CODE_RETRY_WATCHDOG=1
export CLAUDE_CODE_RETRY_WATCHDOG_MAX_USAGE_LIMIT_WAIT_MS=7200000
export CLAUDE_CODE_RETRY_WATCHDOG_MAX_SUBAGENT_MODEL_LIMIT_WAIT_MS=600000
export CLAUDE_CODE_RETRY_WATCHDOG_USAGE_LIMIT_RECHECK_MS=120000
```

**Stalls mid-response.** A stalled connection may be aborted after Claude completed a text block or tool call, or began one after thinking, but before it finished. Claude Code then preserves the completed part, carries on from finished tool calls, and displays `The response above may be incomplete`. For subagent responses and non-interactive sessions, it may first prompt Claude to continue.